A `thinking` block is a content block that Claude Haiku 5.5 can place in a response when it thinks, and adaptive thinking, where the model decides when and how much to think, is on by default. Each such block works only in the account that produced it or in an account linked to that one. An unrelated account cannot put Claude Haiku 5.5 thinking blocks to use on the Claude API.